`budget_tokens` belongs to the thinking configuration of older Claude models, where a Claude API request reads `thinking: {type: "enabled", budget_tokens: N}`. That object does not carry over to Claude Opus 5.6, Claude Sonnet 5.6 or Claude Opus 5.5, each of which answers it with a 400 error. Requests to those three models should either state adaptive thinking or leave `thinking` out altogether, as in this TypeScript SDK call that states it:

```typescript
const stream = client.messages.stream({
  model: "claude-opus-5-6",
  max_tokens: 64000,
  thinking: { type: "adaptive" },
  messages: [{ role: "user", content: "Analyze this problem" }],
});
```